A travel-booking startup runs its itinerary agent on its own servers. A developer is writing an architecture note about what each outbound model request contains. So far he has listed the conversation text, and he wonders whether any identifiers from the company's system go along with it.

They do. In self-hosted Claude Managed Agents, where you host the service and sandboxes, the server makes the model calls, and the Claude API is the default inference provider. A call to the Claude API carries three IDs: the ID of the session that the call belongs to, the ID of that session's agent, and the ID of that session's environment.

These come in addition to the conversation so far, which includes tool inputs and tool results. For calls to the Claude API, his note should list the conversation plus the session, agent, and environment IDs.